# Worked example: reading four entries from the compliance activity feed

Suppose a call to `GET /v1/compliance/activities`, the Compliance API endpoint on Claude Platform that lists an organization's activities, returns these entries. The `actor` object and common fields such as `id` and `created_at` are omitted, and `<profile ID>` is a placeholder.

```json
[
  {"type": "platform_usage_report_claude_code_viewed"},
  {"type": "platform_usage_report_messages_viewed"},
  {
    "type": "platform_user_profile_google_managed_data_controls_updated",
    "user_profile_id": "<profile ID>"
  },
  {
    "type": "platform_vault_archived",
    "vault_id": "vlt_01HX...",
    "workspace_id": "wrkspc_01HX..."
  }
]
```

**First and second entries.** These record that reports were looked at. The first shows that the Claude Code usage report was viewed, and the second shows the same for the messages usage report. Each report has a type of its own, so the `type` value alone tells you which one was opened.

**Third entry.** The Google-managed data controls of a user profile were updated. The `user_profile_id` string is the tagged ID of the affected profile. An `updates` array can accompany this activity, but it is optional, and this entry has none.

**Fourth entry.** A vault was archived on the API platform. Vaults are workspace-scoped containers that hold the credentials agents use to access external tools, and this one event reaches further than the container: whatever credentials the vault stored were archived with it. The `vault_id` identifies the vault. The `workspace_id` is the tagged ID of the workspace that the vault belongs to, and because it is optional, another entry of this type could omit it or set it to null.